**Refusing a pending tool call and explaining why**

When a tool execution in a Managed Agents session is pending, it can be approved with `result` set to `"allow"` or refused with `result` set to `"deny"`. A refusal may include an explanation in `deny_message`, which is optional and limited to a length of 10000. An approval cannot include one, because `deny_message` is permitted only alongside `"deny"`. Both fields belong to the `user.tool_confirmation` event in the Claude API's beta Managed Agents sessions.